One thread ran far longer than its siblings, so it looks like the bottleneck. Whether anything was actually waiting on it is a different matter, and the clock cannot say. In a Claude Managed Agents (beta) run, event timings mark only when phases and threads were active. The waits were set by the agent's written plan and are missing from the timeline. However persuasive the pattern, confirming it means reading that plan, the run's dynamic workflow, before making edits.